# Four kinds of missing data, four responses

The `daily-production-report` skill in Anthropic's Claude for Manufacturing plugin gives Claude a separate instruction for each kind of gap it may meet while writing the morning production report.

| What is missing | Response |
|---|---|
| An earlier day to compare against | Skip the movers section |
| `safety_flagged` on a diagnosis record | Block the record |
| Any diagnosis records | State that safety was not assessed |
| A work order to sales order link | State that impact is not traceable |

**Missing history** is the only case met with omission. The week-over-week movers section normally covers output against plan, OEE (overall equipment effectiveness) by component, downtime minutes and scrap dollars, each with the metric, last week's value, this week's and the change. With no earlier day, the section is dropped instead of shown empty.

**A missing flag** isolates one record. A record from the `breakdown-diagnosis` skill without `safety_flagged` appears only in "Blocked — safety status unknown", placed first above both downtime rankings, with asset, start time and reason. It is unpriced and excluded from the minutes ranking, the frequency ranking and all totals until the flag is known. Ranking it under the label "unknown" is not blocking.

**Missing diagnoses** produce one line after the lockout lines: "Safety status: not assessed (no breakdown diagnosis records in this drop)". Writing "no safety issues" is ruled out, as is reading an empty maintenance or quality export as nothing open.

**A missing link** affects the exceptions: late jobs, machines down, material shortages and quality holds. Each needs its impact on a commitment, read through `sales_order`, because without a consequence it is not actionable. Lacking the link, the report says once, with the count, "commitment impact not traceable: no work order to sales order link in the ERP", and never guesses the order from part and customer.